**Checking my notes: creating a federation issuer and listing them use the same URL in the Claude API, and only the HTTP method changes. Correct?**

Yes, both operations share the path `/v1/organizations/federation_issuers`. A POST to that path creates a federation issuer, and a GET to it lists federation issuers:

```
POST /v1/organizations/federation_issuers
GET  /v1/organizations/federation_issuers
```

The authentication requirement is also the same for the two calls. Each needs an OAuth access token with the `org:admin` scope, obtained from `ant auth login --scope org:admin` or from a workload identity federation rule. Neither the create call nor the list call accepts an Admin API key.